Firm-specific precedents and house style sit on top of five kinds of systems that legal work depends on: contract lifecycle systems, research platforms, document management, e-discovery and data rooms. Together they make up what Anthropic calls the "broad stack" of legal work, a description given in the foreword of its guide "Claude for the legal industry."